Clerk's plugin in the Claude marketplace covers more than sign-in. According to its listing, developers can use it to build multi-tenant B2B (business-to-business) apps with organizations and role-based access. The listing adds two further tasks that the plugin helps with: configuring waitlists and early access flows, and implementing billing.